Gross retention and net retention (NDR) are treated as a pair in the `unit-economics` skill of Anthropic's private-equity plugin (anthropics/financial-services). Gross retention is the percentage of beginning annual recurring revenue (ARR) retained, excluding expansion. NDR is the percentage of beginning ARR retained, including expansion. The skill warns that NDR above 100% can mask high gross churn if expansion is strong enough, and it tells Claude to always show both.